**I've shipped a few Zoom Apps and want a startup check so we don't call APIs that aren't available. Is there a known pattern?**

The Zoom Apps SDK preflight runbook in the partner-built Zoom plugin (anthropics/knowledge-work-plugins) offers a capability probe to run early in app startup. It imports `zoomSdk` from `@zoom/appssdk`, awaits `zoomSdk.config` with five capabilities, logs the running context and supported APIs, and warns if `authorize` is missing.

```javascript
import zoomSdk from '@zoom/appssdk';

async function probeSdk() {
  const config = await zoomSdk.config({
    capabilities: [
      'getSupportedJsApis',
      'getRunningContext',
      'authorize',
      'openUrl',
      'shareApp',
    ],
  });

  console.log('runningContext:', config.runningContext);
  console.log('supportedApis:', config.supportedApis || []);

  const supported = new Set(config.supportedApis || []);
  if (!supported.has('authorize')) {
    console.warn('authorize API unavailable in this context/capability set');
  }
}
```